Access to Claude Mythos 5 is restricted: only organizations verified through Anthropic's verification programs can use it, and the Cyber Verification Program is one such program. The model is a separate offering intended for defensive cybersecurity workflows. In specifications and pricing it is the same as Claude Fable 5, which has a 1M-token context window, 128K max output, and base prices of $10 per million input tokens and $50 per million output tokens.